A manufacturer's general counsel is told that unpaid overtime comes to $30,000 and asks whether that is the full exposure if the workers sue.

The wage-hour-qa skill in the employment-legal plugin of Anthropic's claude-for-legal repository states that FLSA liquidated damages double the back pay. Under 29 U.S.C. §216(b) they equal the unpaid back-pay amount, so $30,000 becomes $60,000.

There is an exception under 29 U.S.C. §260. The employer must prove, to the court's satisfaction, that the violation was in good faith and based on reasonable grounds to believe it was not a violation. The skill's default assumption is that liquidated damages apply, and the employer bears the burden of avoiding them. Any back-pay amount the skill produces is tagged for verification with wage-and-hour counsel before anyone asserts or pays it.